**Q: What does "the rollout switch served off" mean? All my Claude Code mods stopped loading and I haven't touched any settings.**

It means Anthropic has turned installed mods off remotely. The wording shows up in two places with slightly different prefixes.

From `claude plugin test`:

```text
hooks modules are turned off in this process: the rollout switch served off
```

As a refusal reason in the debug log, after `hooks module`, the mod's name, and `not loaded:`:

```text
hooks modules are turned off for installed plugins in this process: the rollout switch served off
```

Read the ending carefully. A similar message that ends in `the rollout switch was saved off by an earlier session` has a different meaning: Claude Code used a saved value that may be out of date.